**Briefing: "The prompting playbook" at Code w/ Claude 2026**

"The prompting playbook" is the title of a session listed for Code w/ Claude 2026. Its page on claude.com describes the topic in one line: "How to apply core prompting principles to agentic systems that plan, act, and adapt."

That line joins two subjects. The first is prompting, the practice of writing the instructions and context that a language model is given, and the session is concerned with the core principles of that practice. The second is agentic systems, which the description characterizes by three activities: they plan, they act, and they adapt. The verb connecting the two is "apply": the stated subject is how to use those core principles when the system being prompted is agentic.

Key details:

- **Title:** The prompting playbook
- **Type of listing:** Session
- **Event:** Code w/ Claude 2026
- **Topic:** applying core prompting principles to agentic systems
- **How the agentic systems are described:** systems "that plan, act, and adapt"
- **Address:** https://claude.com/code-with-claude/session/tyo-the-prompting-playbook